**I build everything in Python. I heard dynamic workflows use JavaScript scripts, so I assume I can't start one from my Agent SDK app?**

You can. A dynamic workflow, the Claude Code feature in which Claude writes an orchestration script that coordinates many subagents, can be launched straight from Python with the Claude Agent SDK. The JavaScript is Claude's to write, and the Workflow tool's runtime executes it. The Python Agent SDK bundles the Claude Code CLI that it drives, and dynamic workflows live in that runtime. You need `claude-agent-sdk` 0.2.90 or later, which bundles a compatible CLI (v2.1.154 or later), and you should know the SDK basics, `query()` and `ClaudeAgentOptions`:

```python
from claude_agent_sdk import ClaudeAgentOptions, query
```